**Reference: the URLs and metadata that must line up for workload authorization grants**

When a self-hosted Claude Managed Agents deployment trades a workload authorization grant (a JWT that it signs) for an access token, two servers publish metadata: the OAuth authorization server and the MCP server. Neither may answer a metadata request with a redirect.

**Authorization server metadata.** The format is RFC 8414 or OpenID Connect. Three fields are required:

- `issuer`, with the exact issuer URL
- `grant_types_supported`, including the JWT bearer grant type
- `token_endpoint`, an `https` URL with no query

A token endpoint on a private address has one more constraint: its host must be the same as the issuer URL's host.

**MCP server metadata.** The format is RFC 9728. Serve it at the well-known address, and also at any `resource_metadata` address that the server names in its `401`.

```json
{
  "resource": "https://tools.example.com/mcp",
  "authorization_servers": ["https://login.example.com"]
}
```

Here `resource` is the URL that agents call, and `authorization_servers` contains the authorization server's exact issuer URL.

**Where the authorization server's issuer URL appears.** With the example value `https://login.example.com`, it shows up in four places:

| Place | Field |
|---|---|
| Authorization server metadata | `issuer` |
| MCP server metadata | `authorization_servers` |
| The grant | held in `aud` |
| The client assertion, if a client is required | `aud` |

The deployment has an issuer URL of its own, which is a separate value. When the authorization server requires a client, the client is registered with `private_key_jwt` under the deployment's key set, and its ID must be something other than that deployment issuer URL.